**Checking what each role grants for one Connector**

An organization on the Claude Platform may want to know, for one particular Connector, what every one of its RBAC (role-based access control) Roles grants. The beta Organization API answers this with a request to a path nested under that Connector:

```
GET /v1/organizations/connectors/{connector_id}/rbac_roles
```

Each call covers one Connector, chosen by `connector_id`. The operation's name in the API reference is List Connector RBAC Roles.